The Google Cloud identity of Claude Code's self-hosted Agent Proxy is the service account that the proxy uses to create tokens for sessions' calls. It must not be able to run code or commands as itself, as the orchestrator, or as any identity with access to the proxy's secrets or to a proxy, runner, or orchestrator disk. It must not be able to impersonate those identities either. Code deployment is limited too: don't let it deploy in a project that has the proxy, its service account, its secrets, a runner, or the orchestrator.